`cma-dispatcher-tls` (a TLS Secret) and `cma-dispatcher-ca` (a ConfigMap) hold the certificate for the dispatcher, the component that assigns sandbox pods to sessions in self-hosted Claude Managed Agents on Kubernetes. The dispatcher serves this certificate and the sandboxes trust it. These commands generate it, store it in namespace `cma`, and delete the local private key:

```bash
(umask 077 && openssl req -x509 -newkey ec -pkeyopt ec_paramgen_curve:P-384 -pkeyopt ec_param_enc:named_curve -nodes -days 825 \
  -subj "/CN=cma-dispatcher.cma.svc" \
  -addext "subjectAltName=DNS:cma-dispatcher.cma.svc,DNS:cma-dispatcher.cma.svc.cluster.local" \
  -keyout tls.key -out tls.crt)
kubectl -n cma create secret tls cma-dispatcher-tls --cert=tls.crt --key=tls.key --dry-run=client -o yaml | kubectl apply -f - &&
kubectl -n cma create configmap cma-dispatcher-ca --from-file=ca.crt=tls.crt --dry-run=client -o yaml | kubectl apply -f - && rm -f tls.key
```